# Claude Managed Agents in the Anthropic Go SDK: the December 2026 additions

Two December 2026 releases of the Anthropic Go SDK (anthropic-sdk-go) extended what Go programs could do with Claude Managed Agents.

## Version 2.17.0, released 2026-12-01

This release brought support for Claude Managed Agents on Amazon Bedrock, and it introduced the `storage_not_ready` error code.

It also gave two SDK components, the session tool runner and the environment worker, a new setting named `MaxConcurrentCalls`. The setting decides whether tool calls that belong to different session threads may overlap:

- Left at its default, it changed nothing, and calls went on running one at a time.
- Set above 1, it let the calls of different session threads run concurrently.
- Set to a negative number, it allowed the same concurrency with no limit.

Concurrency was therefore opt-in, and what it covered was calls from different session threads.

## Version 2.20.0, released 2026-12-09

Eight days later the SDK gained async tools and custom tool policies for Managed Agents. Three additions came with async tools: a `status` field on tool results, a tool named `wait_20261101`, and `capabilities.async_tools`. Managed Agents received two more: `async_tools`, which appeared on both sessions and deployments, and `permission_policy`, which appeared on custom tools.

## Two separate features

`MaxConcurrentCalls` and `async_tools` both concern tools, but they sit in different places. The first is a setting on the Go SDK's session tool runner and environment worker and needs 2.17.0 or later. The second is a field on Managed Agents sessions and deployments and needs 2.20.0 or later. A Go service that runs Managed Agents on Amazon Bedrock needs at least 2.17.0.